`web_search_20250305` is the `type` value that adds web search to a streaming request on the Claude Messages API. It sits in a tool definition inside the `tools` array, next to `"name": "web_search"` and, in this example, `"max_uses": 5`. The Anthropic Python SDK request below streams from `claude-opus-5-6` with `max_tokens=1024` and prints the reply text while it is being produced.

```python
client = anthropic.Anthropic()

with client.messages.stream(
    model="claude-opus-5-6",
    max_tokens=1024,
    tools=[{"type": "web_search_20250305", "name": "web_search", "max_uses": 5}],
    messages=[
        {"role": "user", "content": "What is the weather like in New York City today?"}
    ],
) as stream:
    for text in stream.text_stream:
        print(text, end="", flush=True)
```